Game reviews in a chess coaching app started showing the evaluation of one position beneath a different board. The parser takes each analysis request and reads the next event as its answer.

Position in the stream isn't a reliable link in a Claude Managed Agents (beta) session with async tools, because the agent goes on working while its tool calls run. One possible order places status changes, a `user.message` and an `agent.message` between an `agent.custom_tool_use` event and its `user.custom_tool_result`. Answers to different calls can also be sent in any order, except that a custom tool call that needs confirmation takes its confirmation before its result. The fix is to store open calls keyed by ID and to attach each result to the call whose ID it carries, however many events came between them.